On her first week as administrator at a manufacturing company, Ingrid tries to read the fallback Claude Code configuration that her predecessor stored. The call fails with HTTP 400, and `error.details.error_code` in the body says `cmek_feature_unsupported`. Her first idea is to overwrite the document with a fresh one.

From `GET /v1/organizations/claude_code/managed_settings/rbac_group_default`, this code means that the stored settings document currently cannot be read or replaced, so overwriting is ruled out for now too. Two remedies exist. If Ingrid still needs these settings, she should contact support. If they are no longer needed, the options are to delete the group's settings or clear the default.

The endpoint retrieves the default Claude Code managed settings and is part of the Claude Code Managed Settings API, which is in beta and available only to Claude Enterprise organizations.